The `message_start` event in a Claude API stream with server-side fallback can name either the requested model or the fallback model. Server-side fallback is the beta feature that retries a refused request on another model within the same call. In two situations this first event already carries the fallback model's name: after a refusal that came before any output, and when sticky routing applies.